A team building an invoice-processing assistant has just installed self-hosted Claude Managed Agents on several hosts. Uploading scanned invoices doesn't work, although nobody turned anything off.

On a self-hosted server, the Files API stays off until the server is told where to keep file contents. That choice is `files.store.backend` (environment variable `CMA_FILES__STORE__BACKEND`), which has no default. It takes one of four values: `azure`, `gcs`, `s3`, or `directory`.

Each value has a condition. The `azure`, `gcs`, and `s3` backends need the server to run with `store.backend: postgres`. The `directory` backend is for servers on one host. Because this team's servers span several hosts, it should pick one of the first three, confirm that `store.backend` is `postgres`, add the backend and its location settings to the YAML settings file, and restart the servers.